The client-side fallback middleware, a beta feature that retries a refused Claude request on the next model in a list, ships in seven SDKs: Python, TypeScript, C#, Go, Java, PHP, and Ruby. In these SDKs, a developer adds the middleware to the client with the chosen fallback models and then calls the beta Messages method.